Custom widgets in Claude for iOS (widgets Claude makes in a chat, in beta on Pro, Max, and Ultra) appear as Widgets under Claude in the iOS Add Widget list. Three problems have known causes:

- Claude isn't listed: iOS hides widgets of apps that require Face ID or Touch ID. Touch and hold the Claude icon and tap "Don't Require Face ID."
- Claude is listed but Widgets isn't: update to iOS 26.4 or iPadOS 26.4 or later, and update the Claude app.
- "This widget isn't available for this account" appears: the plan doesn't include widgets.